**API keys for plugins** is a toggle in **Organization settings > Capabilities** that an Owner controls. It is the setting to ask about when your organization doesn't allow API keys for plugins and a service you use with Claude Science needs one. Ask an Owner to turn it on. Claude Science is in beta and requires a paid Claude plan.